**Q: Does Claude Academy have anything aimed at scientists? How long is it, and do I get a certificate or badge at the end?**

Yes. AI Fluency for Scientists is a Claude Academy course, currently marked as beta. It is a structured program that teaches you how to approach your work in an AI-fluent way. The course contains 40 lessons and takes about 3 hours in total.

It does not award a completion badge, so finishing all 40 lessons won't earn you one. What you come away with is the set of things you build during the course: a workspace where Claude knows your research, a weekly paper-finding agent, and a five-task benchmark for testing new models.